"Whose account is this request running under?" asks an engineer on a game-localization service, who assumed that a studio's approved credential would act as the studio administrator who clicked approve.

With a `billing:attribution` connection in Claude Platform OAuth (beta), identity and billing are separate. The access token authenticates as the app's own operator service account, in the app's default workspace, which the API calls the `connection_token_workspace_id` setting. The customer appears on the billing side: on `/v1/messages` and `/v1/chat/completions`, a request made with that token is billed to that connection's customer.

The localization service therefore sends each studio's translation requests with that studio's access token, and the charges go to the studio's Claude organization. The token isn't a general-purpose credential. It works only on a specific list of endpoints, and any other endpoint refuses it.